Before letting her students use an AI tool for research planning, a clinical professor wants to know what it does, in order, and how it learns which state's law applies.

The `research-start` skill in the legal-clinic plugin (Anthropic's anthropics/claude-for-legal repository) lays out the sequence. It tells Claude to load the clinic's jurisdiction, meaning the state, and its practice areas from this file:

```
~/.claude/plugins/config/claude-for-legal/legal-clinic/CLAUDE.md
```

Claude is then to frame the issue specifically and build the roadmap: unverified statutory starting points, case law areas instead of cases, secondary sources and search terms. If the student has uploaded existing research, Claude is to synthesize it and identify gaps. The result goes out under a prominent "leads not authorities" header, because everything in it is a starting point that the student verifies.